**Where to anchor app state when embedding Zoom meetings in React Native**

Command results and native UI transitions are the two things that app-level state handling should be built around, says the Zoom plugin for Claude, a partner-built plugin kept in the anthropics/knowledge-work-plugins repository on GitHub. Its native bridge notes give the reason: event exposure across platforms is limited at present, and the API is command-based, meaning that an app issues a command such as `joinMeeting` and works from its result. The advice concerns the current behavior of the Zoom Meeting SDK React Native wrapper.